**The closing paragraph of `<frontend_aesthetics>`**

Anthropic's `<frontend_aesthetics>` sample, a system prompt snippet offered for frontend design with Claude Opus 4.5 and Claude Opus 4.6, ends with instructions aimed at sameness from one generation to the next. Having already told Claude that it drifts toward "on distribution" outputs, the snippet closes this way:

```text
Interpret creatively and make unexpected choices that feel genuinely designed for the
context. Vary between light and dark themes, different fonts, different aesthetics. You
still tend to converge on common choices (Space Grotesk, for example) across
generations. Avoid this: it is critical that you think outside the box!
```